**Q: Our machines can't reach `downloads.claude.ai`. Can Claude Desktop on 3P pull the model catalog from an internal server, and what do I host?**

Yes. Set `modelCatalogUrl` ("Model catalog URL", a string, since version 2.110.0, not available in the Admin Console). Claude Desktop on 3P (third-party) then gets the catalog of picker names, descriptions and effort options from a mirror inside your network.

Mirror two Anthropic files unchanged: `https://downloads.claude.ai/model-catalog/v1/catalog.json` and its signature file. The app looks for the signature at your configured URL with `.raw-sig.json` added to the path.

```json
{"modelCatalogUrl": "https://mirror.example.com/catalog.json"}
```

With that example value, the signature belongs at `https://mirror.example.com/catalog.json.raw-sig.json`. Use `https://`, and note that the app does not follow redirects.